A PHP scheduling site for music teachers shows "your assistant paused at 14:07", yet a teacher insists it stopped earlier. The code reads the time from a request header, and this particular delivery was a second attempt.

On Claude Managed Agents webhooks (beta on the Claude API and Claude Platform on AWS, header `managed-agents-2026-04-01`), `webhook-timestamp` is stamped when a delivery attempt is signed, and every retry gets a new one. That keeps retries from being rejected by the SDK's freshness check, which refuses payloads more than 5 minutes old. The header is therefore the clock for the attempt, not for the event.

The moment the event occurred is in the payload's `created_at` field. The PHP and Java SDKs expose it as `createdAt`, and the C# and Go SDKs as `CreatedAt`. The site should display `createdAt`.